**`region` for a Google Cloud External Storage bucket**

In the Claude API's beta Create External Storage method (`anthropic-beta: efs-2026-10-01`), `provider_config.region` gives the bucket's Google Cloud region when `type` is `"gcp"`. The value has to be one of the single regions listed in the setup guide, for example `us-east5`. Dual-regions aren't supported, and neither are multi-regions.

```json
{
  "provider_config": {
    "type": "gcp",
    "bucket_name": "acme-inference-data",
    "project_number": "123456789012",
    "region": "us-east5"
  }
}
```